**Making cost values safe for arithmetic**

Summing or dividing cost values in Python fails when one of them is a string. Code that reads Anthropic's Usage & Cost Admin API should therefore accept both forms: leave numbers untouched, pass strings through `float`, and substitute 0 when a `ValueError` or `TypeError` shows that the text cannot be converted. The Claude Cookbook applies this pattern, gated by `isinstance(amount, str)`, to the `amount` field of each `cost_report` result. As a helper function:

```python
def numeric_amount(result):
    amount = result.get("amount", 0)
    if isinstance(amount, str):
        try:
            return float(amount)
        except (ValueError, TypeError):
            return 0
    return amount
```